Rosa runs a small online homeware shop and keeps getting the same kind of email: something arrived broken, and the buyer wants all their money back. She would like to see how Claude would handle one before handing over a real message. The ticket-deflector skill, part of Anthropic's Small Business plugin in the GitHub repository anthropics/knowledge-work-plugins, includes a worked example of exactly this case in the file reference/examples/respond-refund-request.md. The example uses made-up sample data. In it, a customer named Sarah M. writes that her cutting board set arrived cracked and asks for a full refund, quoting order number PP-3847-XXXX. The business owner forwards that email and says only "answer this customer." Reading the file lets Rosa follow what happens after that short instruction, from the first lookup to the closing report.